**Q: My understanding is that with Amass, Claude still has to go through each biomedical database separately and the results stay unconnected. Is that how it works?**

No, Amass describes the opposite. Its Claude marketplace listing says that instead of searching individual databases, the Amass Connector gives Claude access to a unified biomedical knowledge layer in which entities are linked across sources. A clinical trial, for instance, is linked to drugs, diseases, publications and regulatory outcomes. Amass claims three benefits from this linking: richer retrieval, evidence synthesis and scientific reasoning. It also says these come with full source attribution. These are Amass's own descriptions of its product.